**The `/i` flag in the permission reply regex**

The `/i` flag makes a Claude Code channel's verdict pattern case-insensitive, so a reply that phone autocorrect has capitalized still matches. Request IDs issued by Claude Code are lowercase, so the captured ID should be lowercased before it goes back. In this TypeScript, `message.text` is the incoming chat reply:

```ts
const PERMISSION_REPLY_RE = /^\s*(y|yes|n|no)\s+([a-km-z]{5})\s*$/i
const m = PERMISSION_REPLY_RE.exec(message.text)
// when m matches, send request_id: m[2].toLowerCase()
```

Channels, MCP servers that push events into a session, are in research preview; Team and Enterprise organizations must explicitly enable them.